**Which organization list returns `pagination.Page` in Go**

Two page types appear among the beta organization list calls of the Anthropic Go SDK. Listing external keys, federation issuers, federation rules or a federation rule's workspaces yields a `*pagination.PageCursor[...]`. Listing the organization's API keys yields the other type, `*pagination.Page[anthropic.BetaAPIKey]`. That call goes to GET /v1/organizations/api_keys, accepts an `anthropic.BetaOrganizationAPIKeyListParams` value, and is named `client.Beta.Organization.APIKeys.List`.

```go
var page *pagination.Page[anthropic.BetaAPIKey]
var err error

// query is an anthropic.BetaOrganizationAPIKeyListParams
page, err = client.Beta.Organization.APIKeys.List(ctx, query)
```